**Q: I signed my personal AI use policy in "Putting It All Together". Do I get the AI Fluency for Creative Work certificate automatically now?**

No, there is one more step. In Claude Academy's AI Fluency for Creative Work course, you earn the certificate by taking a short assessment, and that assessment comes right after the "Putting It All Together" lesson. Signing the policy finishes the exercise "Your Personal AI Use Policy", and the lesson's reflection questions follow it. The short assessment is what you take next to earn the certificate.